**Who holds the resource doesn't change the EFS feature name**

Either the platform or its customer may hold the encryption key that a customer's traffic uses under Enterprise Frontier Safeguards (EFS) on Claude Platform, and the same is true of the bucket. The features are divided by type of resource and not by holder. Both are found in `programs.efs.features` on the customer's user profile, where the approval's coverage is recorded. Use of the bucket falls under `storage`, while use of the encryption key falls under `cmek`.